Gareth inherited a nightly script that calls the Zoom REST API through an old JWT app on Zoom Marketplace. That app type is deprecated, and he needs a plan for moving off it.

The Zoom plugin's authentication-flows guide, in Anthropic's knowledge-work-plugins repository, gives five steps:

1. Create a Server-to-Server OAuth app, which needs no user interaction and suits backend automation.
2. Request the same scopes (permissions).
3. Replace JWT token generation with the OAuth token endpoint.
4. Test all endpoints.
5. Delete the JWT app.

For the third step, the Server-to-Server token request looks like this:

```bash
curl -X POST "https://zoom.us/oauth/token" \
  -H "Authorization: Basic $(echo -n 'CLIENT_ID:CLIENT_SECRET' | base64)" \
  -H "Content-Type: application/x-www-form-urlencoded" \
  -d "grant_type=account_credentials&account_id=ACCOUNT_ID"
```

Deletion is the last step, so Gareth removes the JWT app only after testing every endpoint his script calls.